Suppose a Claude API conversation is flagged by automated trust and safety systems at Anthropic. The prompts that went in and the outputs that came back may then be held for as long as 2 years. A legal requirement can also lead Anthropic to keep data. Both exceptions apply on top of whatever data handling arrangement an organization has, so they cover customers with zero data retention (ZDR) as well as customers with HIPAA readiness.